**Q: I thought the Salesforce `Sforce-Locator` header told me how many API calls I've used today. Am I mixing something up?**

You are thinking of a different header. As described in the `salesforce-api` skill reference in `anthropics/claude-tag-plugins`, API usage is reported by `Sforce-Limit-Info`, which takes this form:

```
api-usage=<used>/<max>
```

It reflects the API call budget over a rolling 24-hour period. `Sforce-Locator` is unrelated to quotas. It is a continuation token for bulk query results, meaning a value that lets you fetch the next portion of a result set. It paginates the CSV download from the Bulk API 2.0 endpoint `GET /jobs/query/{jobId}/results`, which accepts the params `locator` and `maxRecords`.